Agents and agent knowledge are the subject of `allo_get_agent`, `allo_add_agent_knowledge_website` and `allo_delete_agent_knowledge`. Summary templates have their own set of three tools, namely `allo_create_summary_template`, `allo_get_summary_template` and `allo_delete_summary_template`. Both sets are part of Allo, the sales communication plugin for Claude whose marketplace page is claude.com/marketplace/plugins/allo.